**Q: Does MCP have any formal rule about how long a feature survives once it's deprecated? I need something concrete for our upgrade planning.**

Yes. Revision 2026-07-28 of the Model Context Protocol (MCP) specification adopted a feature lifecycle and deprecation policy through SEP-2596. The policy defined three states for a feature: Active, Deprecated, and Removed. It set the deprecation window at a minimum of twelve months, and it established a registry of deprecated features. For planning, treat twelve months as a floor, since the number is a minimum and not a fixed removal date. Consult the registry to see which features are currently Deprecated, and avoid adopting those in new implementations.